**Q: I found a file called happy-path.md in Anthropic's knowledge-work-plugins repo on GitHub. What am I looking at?**

That file, at `small-business/skills/smb-onboard/reference/examples/happy-path.md`, is reference material for smb-onboard, the onboarding skill of Anthropic's Small Business plugin. It holds two kinds of content: example transcripts of a first session between Claude and a business owner, and pass criteria, which are checklists of what a correct onboarding session has to include.

The owners in the transcripts are made up. The main example follows Maria, sole operator of a hardware store with 3 part-time employees, who starts with no connectors. A second scenario, Branch B, follows Dev, who runs a two-person freelance design studio and uses a CRM that has no Cowork connector.